The operations lead at a wedding-planning startup gives a developer a Claude API key with a note: "This one isn't tied to a single workspace." The developer's Python service, which drafts seating-chart explanations for couples, needs some way to say which workspace it is working in.

When a key is not scoped to one workspace, the Anthropic Python SDK client is told the workspace through a header named `anthropic-workspace-id`. The header goes into the `default_headers` dictionary when the client is created, and its value is the workspace ID, which has the form `wrkspc_...`:

```python
import anthropic

client = anthropic.Anthropic(
    default_headers={"anthropic-workspace-id": "wrkspc_..."}
)
```

The developer replaces the placeholder with the real ID. No key appears in this constructor, since the client picks up credentials from the environment, for example from `ANTHROPIC_API_KEY`.